An OpenTelemetry destination, the object read by the Anthropic Terraform provider's `anthropic_beta_telemetry_destination` data source, is owned by an organization. Each destination is an OTLP/HTTP endpoint that receives exported spans, and it covers some set of the organization's workspaces. Routing follows that coverage: the spans of a workspace are delivered to every destination that both covers the workspace and is enabled. Two enabled destinations covering the same workspace therefore both receive its spans.